**Why /deploy-app beats /deploy**

Three qualities pull on the name of a Claude Code slash command meant for distribution: discoverability (the purpose is clear), brevity (it is easy to type) and uniqueness (conflicts are unlikely). In one illustrative case, `/deploy` is rejected as too generic and likely to conflict, `/app-deploy` for its less intuitive ordering, and `/my-plugin-deploy` as too verbose, which leaves `/deploy-app`. The example appears in the marketplace-considerations reference of plugin-dev's command-development skill, which suggests writing such reasoning, alternatives included, into an HTML comment headed `NAMING DECISION:`.